For Linked billing, which the Claude API offers in beta so that customers pay for a product's Claude usage through their own Claude organization, `user-profiles-billing-2026-10-01` is the required beta header. Its reach is narrow. Only a request that sends `billing_policy` has to include it, and a request from the same back end that leaves `billing_policy` out can go without the header.